The 3-statement-model skill in Anthropic's anthropics/financial-services repository warns of a merged-cell pitfall in Office JS, which Claude uses when running inside Excel. Calling `.merge()` and then setting `.values` on the merged range throws `InvalidArgument`, since the range still reports its pre-merge dimensions. The skill's fix is to write the value to the top-left cell alone and afterwards merge and format the full range:

```js
ws.getRange("A1").values = [["INCOME STATEMENT"]]; const h = ws.getRange("A1:G1"); h.merge(); h.format.fill.color = "#1F4E79";
```